An IT consultant is building a handover sheet for a client and wants to know which details about the client's trace export he can pull from code.

The Anthropic Terraform provider, in public beta, returns them through the `anthropic_beta_telemetry_destination` data source, which reads an OpenTelemetry destination by its ID. It has ten read-only attributes:

- `id`, the destination's `tdst_...` ID
- `display_name`, a human-readable name that is null when none was set
- `created_at` and `updated_at`
- `endpoint_url` and `header_names`
- `state`, whether it receives deliveries
- `traces`, its settings for the traces it receives
- `workspaces`, which workspaces it covers
- `delivery_health`, its most recent delivery results

```hcl
data "anthropic_beta_telemetry_destination" "client" {
  destination_id = "tdst_..."
}

output "name" {
  value = data.anthropic_beta_telemetry_destination.client.display_name
}
```

His sheet should allow for an empty name, since `display_name` can be null.